"Let's give it overnight," Priyanka told her colleagues at an architecture studio after pushing a change to their in-house Claude plugin on Monday. By Wednesday, members on claude.ai still had the old version.

Waiting doesn't help, because a plugin marketplace added in claude.ai organization settings on a Team or Enterprise plan never syncs on a schedule. A marketplace is the Git repository that lists the organization's plugins, and it syncs in two cases. The first is when an Owner selects **Re-sync**. The second is when someone pushes to the repository's default branch while **Sync automatically** is turned on.

At the studio, **Sync automatically** was off, so Priyanka's push started nothing. She asks an Owner to select **Re-sync** to deliver Monday's change. With **Sync automatically** on, later pushes to the default branch sync the marketplace without that step.